Application order in Claude API cost optimization is fixed: free wins first (changes such as prompt caching that lower spend without lowering quality), then effort and budgets, then model choice. A lever's rank by expected savings does not move it forward in that sequence. The rank has two other jobs, which are deciding whether the lever is included and deciding where the eval budget is spent. Every lever that makes the cut is applied and tested as its own diff, so its effect can be attributed and a revert stays clean.